# Questions and Answers: Paths, IDs and Size Limits in `anthropic_beta_bedrock_memories`

The `anthropic_beta_bedrock_memories` data source of the Anthropic Terraform provider lists memories from a memory store. These answers cover how those memories are located, identified and sized.

**What rules does a memory's path follow?**
A `path` is hierarchical, as in `/projects/foo/notes.md`. The first character is always `/`, letter case matters, and no two memories in one store share a path. The upper limit is 1,024 bytes.

**Does the `path_prefix` filter match partial folder names?**
It does not. The prefix matches whole segments and has to end with `/`. With `path_prefix` set to `/notes/`, the memory `/notes/todo.md` is returned, while `/notes-archive/todo.md` is excluded.

**What happens when no prefix is given?**
The whole store is listed.

**Can a path serve as a permanent reference to a memory?**
A path can change, whereas the memory's `id`, a `mem_...` value, survives that change. Operations that retrieve, update or delete a memory take the `id`.

**How large can a memory be?**
The `content` field is UTF-8 text with a ceiling of 100 kB, or 102,400 bytes.

**Can the size be read without fetching the text?**
Yes. The `view` argument determines whether `content` is included, but `content_size_bytes` is set under either view, and it counts the content in UTF-8 bytes.